**One December total, two counting methods**

A courier company's monthly report breaks each connector's calls into reads, writes and unclassified calls. For December 2026, the mix in the second half looks nothing like the first, though dispatchers worked as usual.

The company runs Cowork sessions in the cloud, in Anthropic-managed environments instead of on users' machines. For such organizations, connector usage in the Claude Enterprise Analytics API can shift on December 14, 2026, with no change in use:

| Per-connector field | Possible move |
| --- | --- |
| `distinct_user_count` | up |
| `unclassified_call_count` | up |
| `read_call_count` | down |
| `write_call_count` | down |

Reads and writes can drop because some calls move to `unclassified_call_count`. The two rising fields leave out most cloud-session connector use on earlier dates, which are not restated. The report should present December 1–13 and December 14 onward separately and draw no comparison between their totals.